# Timeline: from a clean review round to sign-off in the Claude Code Migration Kit

The last stretch of `prompts/01-dependency-map.md`, the dependency-map prompt in the Claude Code Migration Kit, runs in this sequence.

**First, a clean round.** Two reviewers sample files to check the script-built map. Whenever a discrepancy is confirmed, the script is fixed for the pattern, the whole map is regenerated, and fresh reviewers take fresh files. The round is clean once both report no missed edges and no invented ones.

**Next, the work manifest.** Claude generates it from the migration order:

```
python3 scripts/make_manifest.py --order migration/depmap/order.txt --out migration/manifest.tsv --sub '<source prefix>=<target prefix>' --sub '<source ext>=<target ext>'
```

The `--sub` substitutions encode the naming rules in §4 of the rulebook. The unit count comes from `wc -l`, not from a narrated total. Later, prompt 04's queue reads `migration/manifest.tsv`.

**Then, the report.** Claude stops and presents the counts, the cycle lists for files and for packages, and the file paths, leaving out the full map. It closes with an estimated duration for the gap inventory, given as wall-clock and active-attention minutes worked out from those counts.

**Also, the cost log.** One timestamped line for the step is appended to `migration/cost-log.tsv`. If the file is absent, Claude creates it with this header:

```
step\ttimestamp\twall_clock_min\ttokens\tsubagents\tmodel
```

Values are plain and tab-separated, carry no `key=` prefixes, and read `unknown` where no real figure is available.

**Finally, the wait.** Nothing downstream gets built until the human signs off.